Before a quarterly cleanup, the platform lead at a language-learning app lists the company's Anthropic credentials from her terminal. Out of habit she adds `--limit 10`, expecting batches of ten until the list ends. Ten rows print, and she nearly concludes that no other keys exist.

The flag means something different here. On most list commands of the `ant` CLI, `--limit` sets the page size and `--max-items` caps the results. The Admin API commands under `ant beta:organization`, which manage the organization on Claude Platform, contain an exception: on the member, invite, workspace, workspace-member and API-key lists, `--limit` caps the results.

```bash
ant beta:organization:api-keys list --limit 10   # at most 10 keys
ant beta:organization:users list --limit 10      # at most 10 members
```

For the cleanup, a cap of ten hides the remaining keys, so her output cannot be read as the complete inventory.